Claude Platform on AWS has a dedicated SDK client, `AnthropicAWS`, documented for each language. Authentication uses SigV4, and short-term API keys are supported as well. Configuration includes a `workspace_id` setting and requirements on the region. Credential precedence is documented for this platform too. `AnthropicAWS` is distinct from the Amazon Bedrock clients, `AnthropicBedrockMantle` and `AnthropicBedrock`.